The `assistant` turn is replayed in `messages` when a cURL request returns a tool result to the Claude Messages API. It sits between the user's original question and the `user` message carrying the result, and in this example it holds a text block followed by the `tool_use` block for the call:

```json
{"role": "assistant", "content": [
  {"type": "text", "text": "Let me check the weather."},
  {"type": "tool_use", "id": "toolu_abc123", "name": "get_weather", "input": {"location": "Paris"}}
]}
```

The same request also resends the `tools` definition.